**Two ways to run a bundled formatter**

Nadia ships a Claude Code plugin that includes a Node formatting script. She wants it to run correctly wherever the plugin is installed, including folders with spaces or special characters in their names.

The script runs as a command hook, which Claude Code executes automatically on an event. In exec form, chosen by setting `args`, no shell is involved and the resolved script path arrives as one argument with no quoting:

```json
{
  "type": "command",
  "command": "node",
  "args": ["${CLAUDE_PLUGIN_ROOT}/scripts/format.js", "--fix"]
}
```

In shell form, chosen by omitting `args`, a shell splits the string into tokens. The equivalent handler needs quotes around the placeholder to survive such paths:

```json
{
  "type": "command",
  "command": "node \"${CLAUDE_PLUGIN_ROOT}\"/scripts/format.js --fix"
}
```

Nadia uses no pipes or `&&`, and her hook references a path placeholder, so exec form is the fit.